Marisol builds the standard PC image for an engineering firm. While pruning it, she finds a colleague's comment guessing that WSL and Hyper-V had to stay switched on so that the analysts' research app could isolate their code.

The guess doesn't match how the Claude Science desktop app works on Windows. Its sandboxed analysis processes run under the member's own account inside a Windows AppContainer, which is the operating system's built-in app isolation. A sandbox launcher that ships inside the app starts those processes, without WSL or Hyper-V, so the app's sandbox gives Marisol no reason to keep either one in the image. The app itself has also closed: access to the standalone Claude Science desktop app ended on December 16, 2026, or January 8, 2027 for Enterprise, and Claude Science is now in Claude.